`UserProfileID`, `SafeguardsStorage`, `TranscriptsStorage` and `ExternalKeyID` are the C# and Go SDK spellings of the fields that create a customer-linked Enterprise Frontier Safeguards (EFS) workspace on Claude Platform. They map to the Admin API as follows:

| C# and Go | Admin API | Value |
| --- | --- | --- |
| `UserProfileID` | `user_profile_id` | Customer's user profile ID |
| `SafeguardsStorage` | `safeguards_storage` | Registered bucket |
| `TranscriptsStorage` | `transcripts_storage` | The same bucket |
| `ExternalKeyID` | `external_key_id` | Key, if one was registered |